Which user type to pick on the consent screen

An administrator at a logistics company is preparing Google sign-in for Claude Desktop on 3P with Google Cloud's Agent Platform (formerly Vertex AI). He worries that Google will need to review his app before dispatchers can log in. His project belongs to the company's Google Workspace organization.

He can avoid the review. In the Google Cloud Console, he opens the project where the Claude models are enabled and goes to **APIs & Services → OAuth consent screen**. There he selects the **Internal** user type, which is the right choice when the project belongs to a Google Workspace organization.

An Internal app is limited to users in that Workspace, and it needs no Google verification, whichever scopes it requests. Internal is strongly recommended for enterprise deployments of in-app Google sign-in. A project outside a Workspace organization must use the External type instead.